Material prices can move after a proposal goes out, and a validity date is what protects the business owner when they do. That date sits at the top of the proposal beside the issue date, the proposal number, and the names and contact details of both the owner's business and the customer. A validity window appears again further down under "Terms", along with the warranty, change-order process, payment schedule and deposit. These placements come from the fallback structure in the proposal-builder skill of Anthropic's Small Business plugin.